**Questions from a new team member about Linked billing**

*What is it, and how stable is it?*
With Linked billing, a customer approves your app so that Claude API requests can be billed to their Claude organization. It belongs to Claude Platform OAuth, a Beta Service: prerelease software that can change and might not be suitable for production use.

*Do we have to design the linking button from nothing?*
No. For this feature Anthropic provides a button labeled "Link your Claude organization". The logo and colors are specified, along with the HTML and CSS for building it.

*Which customer do we link first?*
A test customer. Anthropic's steps for linking a customer and then billing requests to them use a test customer as the starting point.

*Does anything in test setup end a connection?*
Yes. If you remove the test user who approved a connection from your app's **Test users** list, that connection ends, and Anthropic sends the customer no email about it. Deleting your app ends every connection at once, also without email.

*If the person who approved leaves their company, is the link lost?*
It stays. The connection belongs to the whole Claude organization. Members with the Admin or Billing role manage it on the Linked platforms page in their Claude Console, where they can see what your app has cost this month, set a spend cap (a monthly US dollar limit on what your app can bill them), or unlink.

*Can an unlinked customer come back?*
As long as your app still exists, their profile reads **Unlinked** on your User profiles page, and you can link them again with the same profile.